**Reference card: four Ruby calls for an existing Managed Agents agent or session**

Once an agent and a session exist on Claude Managed Agents, these Ruby SDK methods cover updating, listing, archiving and messaging. Each sits under `client.beta` and takes an ID as its first, positional argument. Here `agent` and `session` are the objects returned when they were created.

| Goal | Method | First argument | What to read or send |
|---|---|---|---|
| Change the agent | `client.beta.agents.update` | `agent.id` | read `version` |
| See every version | `client.beta.agents.versions.list` | `agent.id` | read `version`, `updated_at` |
| Archive the agent | `client.beta.agents.archive` | `agent.id` | read `archived_at` |
| Talk to the session | `client.beta.sessions.events.send_` | `session.id` | send `events:` |

**Update.** Besides the ID, supply the agent's `version` and whichever fields change. The result reports the new version number.

```ruby
updated_agent = client.beta.agents.update(
  agent.id,
  version: agent.version,
  system_: "You are a helpful coding agent. Always write tests."
)
puts updated_agent.version
```

**List and archive.** Both calls return timestamps that respond to `.iso8601`. The listing is consumed with a block through `auto_paging_each`.

```ruby
client.beta.agents.versions.list(agent.id).auto_paging_each do |version|
  puts "#{version.version} #{version.updated_at.iso8601}"
end

archived = client.beta.agents.archive(agent.id)
puts archived.archived_at.iso8601
```

**Send.** A message is an event. It goes inside the `events:` array with the type `user.message`, and its `content` is an array holding a text block.

```ruby
client.beta.sessions.events.send_(
  session.id,
  events: [{
    type: "user.message",
    content: [{type: "text", text: "Review the auth module"}]
  }]
)
```

Two names on this card end in an underscore. The Ruby SDK writes `system_:` and `send_(` so that they do not shadow `Kernel#system` and `Kernel#send`, and Managed Agents code uses those forms throughout.